Tokenizer generation determines how many words a Claude context window holds. The dividing line is Claude Opus 4.7, which introduced the current tokenizer. On models that came before it, 1M tokens fits about 750k words; on the current tokenizer, the same 1M tokens fits roughly 555k words. Anthropic also gives a figure for a smaller size, putting 200k tokens at roughly 150k words.